To tell a Claude Managed Agents (beta) agent about a function of your own, describe it with a name, a description, and a JSON Schema for its input, and mark the entry `"type": "custom"`. That entry belongs in the `tools` list passed when the agent is created. It stands in for what the Claude Agent SDK expresses with the `@tool` decorator (TypeScript: `tool()`). In Python:

```python
agent = client.beta.agents.create(
    name="weather-agent",
    model="claude-opus-5-6",
    tools=[{
        "type": "custom",
        "name": "get_weather",
        "description": "Get the current weather for a city.",
        "input_schema": {
            "type": "object",
            "properties": {"city": {"type": "string"}},
            "required": ["city"],
        },
    }],
)
```